Kenji maintains a permit-tracking application for a county IT department. He has been pasting functions into the message box of Claude Desktop and copying the suggested changes back into his editor.

Code is the part of Claude Desktop meant for this. In Claude Desktop connected to Claude for Government, Code is for software development, and it works directly in the folder the user opens. Kenji selects its icon at the top of the sidebar and opens the folder that holds his application. Code is available only if his organization gives it to him, so a developer at another agency may have it while he does not. If he finds no Code icon, the person to ask is his organization's owner.